Archived certificates do not show up when a tunnel's certificates are listed in the Claude API with default settings. To get them along with the rest, set the boolean query parameter `include_archived`, whose default is false, to true on the List Tunnel Certificates request. The beta header below is mandatory because the Tunnels API is in research preview, where changes can come with no deprecation period.

```bash
curl "https://api.anthropic.com/v1/tunnels/$TUNNEL_ID/certificates?include_archived=true" \
    -H 'anthropic-version: 2026-10-21' \
    -H 'anthropic-beta: mcp-tunnels-2026-06-22' \
    -H "Authorization: Bearer $ANTHROPIC_API_KEY"
```